**Which Zoom plan is enough for early development?**

For basic API testing, Zoom's free tier is sufficient, but SDK testing calls for a Pro account. That distinction comes from the testing guide in the Zoom plugin for Claude, published in the knowledge-work-plugins repository by Anthropic. It applies when a developer starts out on a personal Zoom account and sets up test meetings by hand, an approach that the guide lists as "Option 1: Developer Account".